Local employment law, tax rules, employee-representation obligations and data-protection requirements differ materially by country, region, industry and headcount, and they change often. That is the reason Anthropic's claude-for-legal employment-legal plugin gives for limiting an expansion plan to the one country named at intake. Anyone who later adapts the plan for a different country has to run the outside-counsel briefing again. Both points appear in the jurisdiction assumption notice that accompanies the output of the international-expansion skill.